`setx` is the Windows command for storing the API key that the Claude Platform `ant` CLI reads from the `ANTHROPIC_API_KEY` environment variable:

```powershell
setx ANTHROPIC_API_KEY "sk-ant-api03-..."
```

Replace the placeholder with a key from the Claude Console. The change takes effect in a new terminal, so open one before running `ant` commands that depend on the key.